Users who needed the most advanced reasoning capabilities and top performance were the audience for the paid version of Perplexity's search engine, as Anthropic's customer story described it. To give those subscribers a more premium experience, Perplexity let them pick between a pair of advanced Anthropic models. The options were Claude 3.5 Sonnet and Claude 3 Opus.